**Can this block end up in someone else's thread?**

Ask this of any service that runs several users through one worker or lets separate chats share an identifier. Reasoning from Claude Haiku 5.5, or any other Claude API model with preserved thinking, is signed against its own system prompt, tools and prior messages, so placing it in a different conversation produces a mismatch even though no text was rewritten. The sessions item of the preserved thinking code review covers this, with shared session keys and multiplexed users as the things to inspect.